After adding a clickable view to her team's MCP server, Priyanka ran the server on her laptop and wondered why nothing visual appeared anywhere. She began hunting for a bug in her HTML.

There may be no bug. What she built is an MCP App, interactive UI that an MCP server renders inside a Claude conversation, and local work on one has a limit. From the command line, she can check that her server advertises the UI the way an MCP Apps host expects. On the server, that UI is a resource with a `ui://` URI holding the HTML, plus a `_meta.ui.resourceUri` field on the tool that points at the resource. She can also run `node --check server.mjs`, which prints nothing when the JavaScript file parses.

Seeing the UI actually render is a separate step, and it needs the server hosted somewhere Claude can reach it.